**Q: Custom tools in Claude Managed Agents run in my own PHP code, so I figured permissions don't apply and I can execute every `agent.custom_tool_use` event right away. Correct?**

That's mistaken. Before running the tool, read the event's `evaluated_permission`, which holds the permission decision for that call. Two values change what you do:

- With `ask`, the call has to be confirmed before you run the tool.
- With `deny`, never run the tool and never answer the event, so send no `user.custom_tool_result` for it.

Put this check ahead of your tool's execution. Once a call is cleared and has run, return its output through the PHP SDK's beta method `$client->beta->sessions->events->send()` as a `user.custom_tool_result` event whose `customToolUseID` is the ID of the `agent.custom_tool_use` event.